Is it this build, or is it everything? A planetarium's developer sees `scan_unavailable` on the new sky-tour plugin version and cannot tell whether uploading again would help.

The Claude Platform Plugins API uses that `reason` both when one scan could not run and when results are unavailable at the moment. In the second case every scanned version in the response shows it, even `completed` ones. To tell them apart:

1. Reread the version after a few minutes, and act on any changed result.
2. List the plugin's versions, and act on a different result for this version.
3. If another scanned version there does not read `scan_unavailable`, this scan could not run. Get a new scan.
4. Otherwise, do not upload. Start again at step 1.

Requests sending the `ce-plugins-2026-09-01` beta get this value with hyphens.